# Pre-release checklist for a live subagent viewer

Work through these items before shipping a feature that displays what one subagent of a Claude Managed Agents (beta, header `managed-agents-2026-04-01`) session is doing. A subagent works in a session thread; the primary thread is the session-level event stream.

**The viewer reads the right stream.** The primary thread gets critical events proxied from other threads, which is too little for showing an agent's reasoning and tool calls. The viewer connects to `/v1/sessions/{session_id}/threads/{thread_id}/stream`, and it can list the thread's past events as well.

**Messages print, and the loop ends.** The Python baseline writes out text blocks and stops at idle:

```python
with client.beta.sessions.threads.events.stream(
    thread.id,
    session_id=session.id,
) as stream:
    for event in stream:
        match event.type:
            case "agent.message":
                for block in event.content:
                    if block.type == "text":
                        print(block.text, end="")
            case "session.thread_status_idle":
                break
```

**Previews are requested on the subagent's connection.** A preview is text shown while the model is still generating it, enabled with the `event_deltas[]` parameter. Thread streams accept the same parameter as the session-level stream. Each connection previews just the thread it reads, so setting `event_deltas[]` on the session-level stream yields nothing from a child thread.

**Late joiners see earlier events.** A thread stream does not replay what happened before the connection opened. The viewer opens the stream, then lists the thread's events, then discards every streamed event whose `id` the list already returned.

**An empty list is tolerated.** For a thread of a workflow run (a server-run program written by the primary thread's agent), the list can be empty just after `session.thread_created`, because the server writes the thread's first event afterward.